**Briefing: the Brisk Teaching connector for Claude**

Brisk Teaching is a connector in the Claude marketplace on claude.com. It brings a teacher's classroom toolkit into Claude, and its listing sums up its purpose in one line: "Turn your ideas into interactive student activities, standards-aligned materials, and teaching resources."

**What it makes.** The marketplace listing names interactive student activities, quizzes and standards-aligned lessons, and adds "and more."

**How it is used.** According to the listing, the user describes what they need, and Brisk builds the material in the user's account with easy-to-share links. The user can edit and refine the result and then bring it to students when ready.

**What tools it provides.** The connector comes with nine tools. Sorted by the verb that opens each name, they fall into five groups:

| Opening verb | Tools |
|---|---|
| create | `create_teaching_resource`, `create_boost_activity`, `create_batch_feedback_assignment` |
| get | `get_boost_activity`, `get_teacher_context`, `get_teaching_resource` |
| generate | `generate_next_ideas` |
| list | `list_standards` |
| finalize | `finalize_boost_activity` |

Three of the nine names begin with "create" and three begin with "get," while "generate," "list" and "finalize" each open a single name.

**Where to find it.** The Brisk Teaching page is at https://claude.com/marketplace/plugins/brisk-teaching, and it carries an "Add to Claude" link.